Kwame administers Claude for an architecture studio. A friend's firm set things up recently, and its staff can let Claude send mail without confirming each message. Kwame's colleagues can't, so he plans to uninstall the integration and install it fresh.

That workaround fails. Claude's Microsoft 365 connector has a limit that keeps users from choosing Always allow (use without asking) for 11 Outlook, Calendar, and Teams write tools. It applies to Team and Enterprise organizations that added the connector before November 9, 2026, as Kwame's studio did. Organizations adding the connector for the first time after November 9, 2026 don't have the limit, unless they have enabled HIPAA. Removing the connector and adding it again usually keeps the original install date and doesn't remove the limit. Anthropic will remove it on or after December 9, 2026, except for organizations that have enabled HIPAA.